Breakpoint placement in a Claude prompt cache pre-warm request (a Messages API call with `max_tokens: 0`) follows one rule: `cache_control` goes on the last block shared with the follow-up request, typically the system prompt or tool definitions. Two settings should match as well, the thinking configuration and `output_config.effort`. Both are rendered into the prompt, so differing values can produce an entry that real traffic never hits. Separately, a `max_tokens: 0` request is rejected with an `invalid_request_error` if it sets `thinking.type: "enabled"`.